**Q: My bids are a mess, and every vendor laid theirs out differently. I assume I have to copy everything into one tidy template before Claude can compare them?**

No, that preparation isn't needed. Claude works with a variety of file formats and types of data, so vendor proposals don't have to be organized or cleaned up before you upload them. Add them to the conversation as you received them, with the (+) button in the chat or by dragging them in. Claude reads the unstructured documents, extracts the pricing and terms from each one, and builds the structured comparison itself. Your time is better spent telling Claude what matters for the decision, so that the spreadsheet covers the points you need.